The `file` source type lets a `document` block in the Claude Messages API reference a plain text or PDF file uploaded through the Files API. Its `file_id` field takes the `id` returned by the upload, and citations are enabled on the same block. In this Python SDK example, the variable `file_id` holds that `id`:

```python
client = anthropic.Anthropic()

cited_response = client.messages.create(
    model="claude-opus-5-6",
    max_tokens=1024,
    messages=[
        {
            "role": "user",
            "content": [
                {
                    "type": "document",
                    "source": {"type": "file", "file_id": file_id},
                    "citations": {"enabled": True},
                },
                {"type": "text", "text": "Summarize this document."},
            ],
        }
    ],
)
```